A proposal about token semantics, credential semantics, application identity, authorization policy or authorization protocol mechanics in the Model Context Protocol (MCP) falls outside transport work. The Auth IG keeps authorization mechanics, and the Security IG keeps the broader security requirements. A narrower question does involve transports: how a binding carries agreed authorization data. On that point, the group that coordinates with the others is the MCP Transports Working Group.